The PHP, Ruby and Rust SDKs each offer a beta client for Claude Models on Google Cloud (Anthropic managed), the Anthropic-operated Claude API reached with Google credentials. PHP installs with `composer require anthropic-ai/sdk google/auth`:

```php
use Anthropic\GoogleCloud\Client;

$client = new Client();
```

Ruby installs with `gem install anthropic googleauth`:

```ruby
client = Anthropic::GoogleCloudClient.new
```

Rust installs with `cargo add anthropic --features google-cloud`:

```rust
let client = anthropic::platforms::google_cloud::Client::from_env()?;
```